`Your organization's launcher isn't set up on <host>` is the card that Claude Desktop shows for a refused inference credential kind under two conditions: `claudeCodeProcessWrapperEnabled` is on, and the Linux or macOS host of the SSH remote session names no launcher to start Claude Code. In that situation it takes the place of the usual card for this cause, "SSH sessions can't use your model provider settings".